Claude Academy's summary of how Claude handles a nonprofit's data restates Anthropic's public documentation in plain English, as answers to six common questions with a link to the public page behind each. It isn't legal advice. Where the summary differs from the organization's agreement with Anthropic, the agreement governs. For most Team plans, that agreement is the Commercial Terms accepted at signup.